Silence from a Zoom Windows Meeting SDK app, where authentication or meeting status changes but nothing is output, points to callbacks that are not firing. Three of the suspects concern the event listener: it was deleted too early, it was attached after the SDK methods were already called, or it was not created with `new`, which matters since the SDK handles the listener's lifecycle. The fourth is a Windows message loop that isn't running. The Zoom plugin's troubleshooting guide gives this checklist for cases where `SetEvent()` was called without effect.

```cpp
MSG msg;
while (PeekMessage(&msg, NULL, 0, 0, PM_REMOVE)) {
    TranslateMessage(&msg);
    DispatchMessage(&msg);
}
```